Real-time alerts about new community legal skills and updates are the one thing a Legal Builder Hub user gains by adding a connector. Without it, news of updates waits until the following run of `/legal-builder-hub:auto-updater` or `/legal-builder-hub:registry-browser` rather than arriving proactively. Nothing essential is lost, since browsing, installing, QA and updating need only file access. The connector in question is Slack, which the `legal-builder-hub` plugin treats as optional and checks for during its `cold-start-interview` skill.